If Claude's output still needs a manual fix after a skill has been applied, the place to improve is the skill, where some line deserves sharpening. Such gaps show up when the new result sits beside the example originally pasted into the skill, with structure and register compared between the two. This comparison is how a user judges the output quality of a Claude Skill.